**Q: From what I remember, the `build-mcp-app` scaffold creates a new HTTP transport on every request, and a local app uses stdio instead. True?**

True. The scaffold in the `mcp-server-dev` plugin's `build-mcp-app` skill serves MCP through an Express `POST /mcp` route. Each request gets its own `StreamableHTTPServerTransport`, which is closed on the response's `close` event. Here `server` is the scaffold's `McpServer`:

```typescript
const app = express();
app.use(express.json());
app.post("/mcp", async (req, res) => {
  const transport = new StreamableHTTPServerTransport({ sessionIdGenerator: undefined });
  res.on("close", () => transport.close());
  await server.connect(transport);
  await transport.handleRequest(req, res, req.body);
});
app.listen(process.env.PORT ?? 3000);
```

For local-only widget apps, such as ones that drive a desktop app or read local files, swap the transport to `StdioServerTransport` and package the app via the `build-mcpb` skill.